Sofia writes Go admin tooling for a software reseller. To find the workspaces tied to a few user profiles, her script lists every workspace and filters in a loop. Her skills report also cannot show which plugin a skill relates to.

Version 2.19.0 of the Anthropic Go SDK (anthropic-sdk-go), released on 2026-12-07, addressed both. It added a `user_profile_ids` filter to list workspaces, so she can pass the profile IDs in the request and drop the loop. It added `plugin_id` to organization skills analytics, which gives her report the missing column. Two error additions came in the same release: the `storage_capacity_reached` error code on workspaces, and typed errors for the eligibility list methods of beta user profiles. Sofia's tooling needs 2.19.0 or later to use them.